Finance engineer Amara named the second version of her team's MCP server `reports__v2`. To pre-approve its tools in Claude Code, she tried the allow rule `mcp__reports__v2`, then the shorter `mcp__reports`. Neither one approved anything from the new server.

The double underscore in the name is the cause. Claude Code reads both of those entries as rules for a server named `reports`, so as allow rules they don't match the tools of `reports__v2`. When an MCP server's name contains `__` or ends in `_`, the permission rule should use the wildcard form, `mcp__<server>__*`, with the whole name:

```json
{
  "permissions": {
    "allow": ["mcp__reports__v2__*"]
  }
}
```

Deny and ask rules behave differently: in those roles, `mcp__reports__v2` and `mcp__reports` each also cover every tool of the `reports__v2` server.